**Q: I assumed the sample palette in the claude-cookbooks applying-brand-guidelines skill is just a list of hex codes. Is there nothing for print?**

Print is covered too. The skill's REFERENCE.md, written for the fictional Acme Corporation, has one table for digital colors and another for print.

Each digital color has a hex code, RGB values and an intended usage, such as primary headers and CTAs (calls to action), body text, positive values, warnings, errors, muted text or backgrounds. Each print color has CMYK values and a Pantone match.

Acme Blue shows the difference. On screen it is #0066CC, or RGB 0, 102, 204, used for primary headers and CTAs. In print it is CMYK 100, 50, 0, 20, matched to Pantone 2935 C. The digital table lists seven colors, while the print table lists only Acme Blue and Acme Navy.